**Q: Halfway through a session my agent needs new instructions, and its context is getting long. The Claude model has preserved thinking. What are my options?**

Two mechanisms are recommended for this: mid-conversation system messages and server-side context management. On Claude models with preserved thinking, they take the place of three habits that you should drop, namely editing earlier messages, rebuilding the system prompt or tools, and summarizing earlier turns in place.

The reason to switch is that each of those three edits invalidates every later thinking block, and the Claude API can respond to the request with a 400 error. So leave the existing conversation as it stands, keep appending assistant turns exactly as they were returned, thinking blocks included, and make your changes through those two mechanisms.